**Briefing: the Step 2 bakeoff in Run 1 of the Claude Code Migration Kit**

*Context.* Run 1 (2026-06-10) tested the Claude Code Migration Kit by porting the Python library toml 0.10.2 to TypeScript. The bakeoff set a translator that followed the kit's rulebook against a native translator and compared their output.

*Agents.* The bakeoff had 2 translators, with translator B quarantined in a scratch directory outside the repo. The run's other agents were 1 diff inspector, 1 inventory proposer, 2 skeptic reviewers working in separate contexts on disjoint batches, 1 fix agent and 3 implementers. Together they consumed about 1.1M subagent tokens.

*Scorecard.* The comparison found 14 material differences:

| Verdict | Count |
|---|---|
| Rulebook right | 9 |
| Native right | 2 |
| Both defensible | 2 |
| Both wrong | 1 |

Beyond these, 9 rulebook silences were flagged, and 10 amendments went in at the gate.

*The both-wrong case.* Where Python crashes, the rule-following translator silently produced corrupted output, `"01xundefined"`. Nothing in the pre-amendment rules forbade it. The kit's run notes judge that this class of bug would have been repeated across the entire fan-out.

*Side discovery.* Working independently, the quarantined native translator found 2 behaviors in the upstream Python library that were classified as defects for porting purposes. The library emits invalid TOML near control characters, and it crashes on a leading control character. The ruling was to reproduce such behavior bug-for-bug, mark it BUG(port) and fix it only after parity. That ruling is now rulebook amendment A2.1.